**Q: My skill needs a helper shell script. What directory structure will Claude Managed Agents recognize in a mounted repo, and where does the script go?**

Claude Managed Agents (beta) looks for repository skills at exactly `.claude/skills/<skill-name>/SKILL.md`. The `.claude` folder sits at the repository root, and each skill gets its own directory exactly one level below `skills`. Supporting files live inside that skill directory, next to the `SKILL.md`:

```
.claude/skills/code-review/SKILL.md
.claude/skills/release-process/SKILL.md
.claude/skills/release-process/scripts/run_checks.sh
```

Here `code-review` is a skill with only its instructions, while `release-process` also ships a script in a `scripts` subfolder. Both skills are found by the scan at session start.